There is no balance to top up and no committed amount to agree to when you run Claude through Microsoft Foundry. A finance lead who asks how many units remain in the account is asking about something that does not exist in this billing model. Usage is counted as it occurs and shows up afterward on the monthly Azure invoice. The unit doing the counting is the Claude Consumption Unit (CCU), which is not a prepaid credit.